A product manager asks Idris for a readout that says how many steps are finished, how many are under way, and what the agent is doing at the moment.

Todo tracking in the Python Agent SDK supplies all three. Given a dict `self.tasks` built from Claude's `TaskCreate` and `TaskUpdate` calls, the summary counts tasks with status `completed` out of the total and counts those `in_progress`. For an in-progress task, it shows the `activeForm` label in place of the `subject` when that label exists.

```python
completed = len([t for t in self.tasks.values() if t["status"] == "completed"])
in_progress = len([t for t in self.tasks.values() if t["status"] == "in_progress"])
print(f"\nProgress: {completed}/{len(self.tasks)} completed")
print(f"Currently working on: {in_progress} task(s)\n")

for task_id, task in self.tasks.items():
    text = (
        task["activeForm"]
        if task["status"] == "in_progress" and task.get("activeForm")
        else task["subject"]
    )
    print(f"{task_id}. {text}")
```

Models other than Claude Opus 4.7, Claude Sonnet 4.6, Claude Haiku 4.5 and earlier ones need the session opted in to these tools.